The Claude Cookbook "Latency Optimization on the Claude API" (November 2, 2026) drew its results from a synthetic workload whose tools answer instantly, so real lookups add waits that its figures leave out. Testing focused on 5.5 models and the Messages API. Output speed, thinking and settings like fast mode can change between model generations. The Agent SDK, Claude Code and other frameworks have latency levers of their own, which the cookbook doesn't cover.